# Decision guide: getting plugin hooks to run over SSH in Claude Desktop

Use this guide when a plugin's hook fails to run in a Claude Desktop SSH session, where Claude Code works on a remote machine. A hook is a part of a plugin that runs a command. Desktop can drop hooks when it copies a plugin to the remote machine.

**Does your organization count on this hook to block actions?**
Ask your administrator to define the hook on the remote machine. Installing the plugin there yourself is not the route for this kind of hook.

Otherwise, match what you observe to a row.

| What you observe | What to do |
|---|---|
| `<plugin> runs without its hooks on <host>`, together with a step to take | Carry out that step, then start a new session. |
| `A hook of the "<plugin>" plugin gave no usable answer` | Install the programs that the hook's command calls, such as `python3` or `jq`, on the remote machine. |
| The plugin comes from your organization | Ask the organization's administrator to define the hook on the remote machine. |
| The plugin comes from anywhere else | Install the plugin on the remote machine. |
| The plugin comes from anywhere else, and your organization limits hooks | Ask your administrator to add the hook to managed settings instead of installing the plugin. |

The two messages call for different repairs. The first one carries its own instruction, and a new session follows once you have done it. The second one sends you to the hook's command to see which programs it needs, and those programs must be installed on the remote machine.